**Q: Frontify plugin for Claude: which tools add a new asset or a new version of one?**

A: The tools listed for the Frontify plugin in the Claude marketplace include four for this job. Two of them create assets: `frontify_create_asset` and `frontify_create_asset_from_url`. The other two add a revision to an asset: `frontify_add_asset_revision` and `frontify_add_asset_revision_from_url`. The names form two pairs, each with a plain tool and a counterpart ending in `_from_url`. They fit the listing's statement that users of the plugin can upload files, alongside sorting them into folders or collections and applying metadata.